Near the end of a long setup conversation, a clinic director can't remember whether he ever uploaded the handbook he promised. He'd rather not discover the omission once students arrive.

Anthropic's legal-clinic plugin, in the claude-for-legal GitHub repository, guards against this. Its `cold-start-interview` skill tells Claude never to write a practice profile, the clinic's configuration, with silent gaps. Before writing, Claude reviews the interview and lists every question that was skipped or answered with a placeholder. Examples include ethical preconditions still open, practice areas without templates, supervision-flag triggers not set and a handbook promised but not uploaded.

Claude then says, "Before I write your practice profile, here's what's still open: [list]. Want to fill any of these now, or leave them as placeholders?" and waits. The aim is that each placeholder reflects the supervising attorney's deliberate choice, "not a question that scrolled past."